A piano teacher has several families behind on lesson fees, and one of them has never signed up for the payment service she uses. She wants to be sure that family's reminder doesn't vanish if sending fails. According to the invoice-chase skill in Anthropic's small-business plugin, PayPal reminders only work if the customer has an active PayPal account.

If PayPal returns a send error, the skill tells Claude to fall back to queuing a mail draft and to report the fallback in these words: "PayPal send failed for [customer] — queued as [mail app] draft instead." The bracketed parts stand for the customer's name and the mail app. The instruction is explicit that the reminder must not be silently dropped, so the teacher learns of the failure and has a draft waiting.